Subagent and skill autocomplete in the dispatch input of Claude Code's agent view can take a plugin directory into account, just as the sessions dispatched from that input do. Claude Code v2.1.200 introduced this for the research-preview screen that manages background sessions. Position on the command line matters: the behavior applied to a `--plugin-dir` flag placed after the word `agents` in `claude agents`.